An apartment-hunting service is moving its listing-research feature from direct Messages API calls to Claude Managed Agents. The old version showed renters a brief line about what Claude was considering, and the developer is searching the agent's configuration for somewhere to paste `"display": "titles"`.

No such place exists. Those lines were thinking titles, a beta feature that streams short status text while Claude reasons, and they are available only on the Messages API. They are controlled by `thinking.display`, and a Managed Agents agent has no `thinking` field, so it has no display setting either.

To show renters what the agent is doing, the service should follow the agent's progress with session events. Any feature that stays on the Messages API can keep its titles by streaming the request, setting `thinking.display` to `"titles"`, and sending the `thinking-display-titles-2026-12-01` beta header.